**Changing server settings while an MCP task is running**

Connection settings for a Model Context Protocol server in Claude Code include its URL, command, args, env, headers and timeout. When they differ from what they were at the creation of an MCP task, a long-running job on that server, Claude Code can lose access to the task. Put the previous values back and resume the session another time. You can recognize the problem by a status message that starts with `server '<name>' was reconfigured to a different transport since this task was created`.